**`/plan [open|description]` in Claude Code**

`/plan` tells Claude to write a plan before it begins the work. The plan is written in plan mode or in a sidebar. You can follow the command with an optional description, and Claude then starts with that task:

```
/plan fix the auth bug
```

The other accepted argument is `open`, which opens the session's plan in a local terminal session.